**Worked Example: Provisioning Claude Connectors Through Okta**

Consider an organization that uses Okta as its identity provider, meaning the system IT already runs to manage employee logins. Its staff work in Slack, Notion, Linear, and Datadog, and IT wants them to reach those services from Claude through MCP connectors.

First, the admin checks the identity provider. Claude's enterprise-managed authorization lets admins provision MCP connectors through an identity provider, and Anthropic's changelog says support starts with Okta. This organization meets that condition.

Next, the admin compares the four services with the supported list, which reads Datadog, Notion, Slack, Asana, Atlassian, Canva, Figma, Granola, Linear, and Supabase. All four appear on it. Slack, Notion, and Datadog were added when the feature became generally available, and Linear is among the other seven.

The admin then provisions those connectors through Okta, which keeps control of connector access in the system the IT team already operates.

Finally, an employee logs in for the first time. Under enterprise-managed authorization, people get connector access automatically on first login, so this employee has access to the provisioned connectors at that point.